**Q: When implementing Zoom Windows Meeting SDK interfaces, my understanding is that I can rename the parameters in my overrides as long as the types line up. Is that correct, and what other rules should I know?**

That's correct: parameter names can differ, but types and order must match exactly. This is the last of four critical rules in the Virtual Method Implementation Guide that ships with the partner-built Zoom plugin in Anthropic's `knowledge-work-plugins` repository. First, implement all pure virtual methods (those marked `= 0`), with no exceptions. Second, include the WIN32-conditional methods, which are required even though they sit in `#if defined(WIN32)` blocks. Third, remember that the SDK version matters, because different versions have different required methods. Fourth, use exact signatures.